**Q: Our company has its own schemas and a couple of proprietary instrument formats. How would we adapt the instrument-data-to-allotrope skill to them?**

The skill, part of the bio-research plugin in Anthropic's anthropics/knowledge-work-plugins repository, converts instrument files to Allotrope Simple Model (ASM) format and suggests three ways to customize it for an organization. First, modify the files in `references/` so that they include your company's specific schemas or ontology mappings. Second, use an MCP (Model Context Protocol) server to connect to the systems that define your schemas, such as your LIMS (laboratory information management system), data catalog or schema registry. Third, extend the `scripts/` to handle proprietary instrument formats or internal data standards. Your proprietary formats fall under that third route.